**Catching a managed policy that omits the starting model**

A managed policy can list no models at all, or it can skip the model Claude Code starts on without setting `model` or `enforceAvailableModels`. Since Claude Code 2.1.284, either condition is flagged when the Claude apps gateway starts up. The gateway issues a startup warning in both cases, and the policy field being checked is `availableModels`.